With `cert_dir` set to `/run/swa-agent/anthropic` and `jwt_svid_file_name` set to `token`, spiffe-helper stores the JWT-SVID (the identity token from Idira Secure Workload Access, SWA) at `/run/swa-agent/anthropic/token`. The Anthropic SDK goes back to that file whenever a new access token is required, so it has to know the location. Reading the file is enough to use the Claude API under the workload's identity, so restrict its permissions. The environment variable that gives the SDK the path is `ANTHROPIC_IDENTITY_TOKEN_FILE`.